**How to install the single-cell-rna-qc skill in Claude Code**

Use these steps when you want Claude Code to run quality control (QC) on single-cell RNA-seq data. The single-cell-rna-qc skill equips Claude to do that work according to scverse best practices, with MAD-based filtering (filtering based on the median absolute deviation) and a comprehensive set of visualizations. It handles data in `.h5ad` files and in `.h5` files.

**Step 1: Download.** Get the ZIP file for the single-cell-rna-qc skill.

**Step 2: Unzip into the skills directory.** On your own computer, make a new folder called `single-cell-rna-qc` inside `~/.claude/skills/` and unzip the download into it. The skill includes a file named `SKILL.md`, and the location of that file tells you whether the unzip went to the right place. It should be at exactly this path:

```
~/.claude/skills/single-cell-rna-qc/SKILL.md
```

If `SKILL.md` ended up anywhere else, for example one folder deeper, move the skill's contents so that the path matches the line above.

**Step 3: Confirm the installation.** Start Claude Code and run this command:

```
/skills
```

Look for `single-cell-rna-qc` among the skills listed. Seeing the name there is the check that completes the setup, and you can then ask Claude to perform quality control on one of your `.h5ad` or `.h5` datasets.